**The "summary written while you were away" notice in Claude Code**

In Claude Code's VS Code extension chat panel and in the desktop app, you may see this notice:

```text
Compacted using a summary written while you were away · turn off with "idleCompaction": false in settings.json
```

It reports that Claude Code replaced the earlier part of your conversation with a summary, and that Claude now works from that summary. The cause is idle compaction, which condenses a long conversation you stepped away from. The notice is informational, and you don't need to take any action.